A company with two Anthropic organizations should not expect to move an Amazon S3 bucket, or its name, key, or roles, from one organization's customer-owned storage to the other's. In the Enterprise Frontier Safeguards beta, all four become bound to whichever organization uses the bucket first. The binding happens when an API attach request first succeeds, when a workspace is created with the bucket, or when the bucket is selected for a workspace and saved. Anthropic describes this as a tie to one organization and says to treat it as permanent.